**Q: What if some piece of code simply can't be translated safely? Does the Claude Code Migration Kit let agents use something like `unsafe`?**

Within limits. Section 3 of the kit's `templates/RULEBOOK.md`, "The sanctioned escape hatch," gives translations that can't be expressed safely exactly one pressure valve, used visibly. Every use carries a justification comment in this form:

```
// SAFETY: <why this is sound>
```

The team fills in what the escape hatch is. The template's example allows `unsafe` where the original code was already unsafe, but never to silence the borrow checker on safe logic. Under that example rule, an agent facing a borrow-checker complaint about safe code can't reach for `unsafe` to quiet it.